Repeated Claude API calls can reuse a cached prefix when they send an unchanged set of Agent Skills, the packaged instructions, scripts and resources that extend Claude. Two things should stay constant between calls: which Skills appear and the sequence they appear in. The mechanism behind this is placement. Whatever is listed under `skills` in the Messages API `container` gets written into the system prompt using a fixed ordering, so a matching list yields a matching prefix, and a changed list breaks the cache that prompt caching built.